**Q: I do computational biology and I'm curious whether anyone has vouched for a particular Claude model in my field. Any endorsements, and what strengths did they list?**

Opus 4.5 received one. A customer quoted on Anthropic's Claude for Life Science Teams page said: "Opus 4.5 is an incredible model and a great choice for computational biology." The customer gave three strengths to support the recommendation, saying that Opus 4.5 is excellent at coding, at reasoning about biology and at understanding scientific figures. This is that customer's assessment, and it concerns Opus 4.5 specifically, so it should be read as a statement about that model version.